**The ReAct loop: Thought, Action, Action Input, Observation**

The ReAct loop in the Claude Cookbook's LlamaIndex tutorial (March 2024, Python) has four repeating parts. Thought is the model's reasoning, Action names a tool, Action Input holds that tool's kwargs (keyword arguments), and Observation is the tool's response. The cycle repeats until the agent can give an Answer. In the notebook, which configures Claude Opus 5.5 as the LLM, the question "What is 20+(2*4)? Calculate step by step" took two rounds. The agent called `multiply` with a=2 and b=4 and observed 8, then called `add` with a=20 and b=8 and observed 28.